**Q: Code, a model, or humans: which should grade my Claude eval?**

That depends on the kind of answer, and one eval can mix them. Use code wherever an exact check works, such as a project ID like `MER-2524` or a status limited to `on_track`, `at_risk`, or `delayed`. Use an LLM judge, a second model that decides whether an answer is right, where two different sentences can both be correct, such as a description of a project's top risk. Use people where the answer comes down to judgment, and for specialized, high-stakes work. The rule is to pick the quickest method that's also reliable and scales. Human grading gives the best quality but is slow and costly, so it comes last.